**Does a key service outage damage what's already stored?**

Slightly panicking here. Our key management service is unreachable, and our Claude Platform workspace encrypts with a key kept there. Is existing data being altered or wiped?

**Answer:** What's already stored is unchanged. The effect on existing data is about decryption: once your customer-managed key (CMEK) stops working, Anthropic can't decrypt what that key protects until your key management service can be reached again. Restoring access to the service is the remedy. New records are a separate matter, because records Anthropic can't encrypt during the outage aren't kept. Requests can keep succeeding for up to an hour and then fail. All of this concerns customer-managed keys, which organizations get through Enterprise Frontier Safeguards, in beta, or Enterprise Data Controls.